**Q: I allowed `Bash` as a whole tool in Claude Code, so I thought every shell command would run without asking. Why did I get a permission prompt for a write to a credentials file?**

A whole-tool allow rule stopped covering that kind of write on October 1, 2026. Claude Code 2.1.287 changed whole-tool `Bash` allow rules, along with hooks that allow a command, so that they prompt for certain shell writes rather than run them. The affected writes are those to files that Claude Code's file tools refuse outright: the Anthropic profile store and the host credentials file. A prompt on a shell write to either one is the expected result of that change.